An operations manager runs his department on dozens of linked spreadsheets that break whenever someone renames a column. He wonders what a leader would say after moving away from that way of working.

Maria Pia Garcia, Strategic Transformation Director at Mercado Libre, described it in Anthropic's case study on the company's use of Claude: "I'd almost say we no longer use spreadsheets—everything's automated, and we have dashboards built on Claude all over the place. Now we're redesigning core processes from scratch, AI-first—things people always dreamed of but thought were impossible." Her word "almost" matters, since she stops short of saying spreadsheets are gone. Garcia names two stages: automation with dashboards built on Claude, and then the redesign of core processes from scratch, which she described as under way at Mercado Libre.